**Q: We want one rule applied to Claude in dozens of Slack channels. I assume we paste it into each channel's settings?**

You don't have to. Claude Tag (Claude in Slack) has two fields in its admin settings for standing rules across many channels. **Workspace instructions** reach every channel in that workspace, and **Slack instructions** reach all of Slack.

An organization Owner can write these, and a Claude Tag admin can write them for a workspace. Ordinary channel members can't, so take the rule to one of those people. The per-channel setting you had in mind is the **Channel instructions** field on a channel's Configure page, which reaches only that channel and sits alongside whatever an admin has set for the workspace or organization.